Raj plans a nightly cleanup job that switches off every Claude API key in his organization with no end date. A colleague points out that the checkout service's key may match that rule.

A key deactivated through the Admin API starts failing requests immediately, and a "no expiry" rule flags keys even when they serve production traffic. The audit script should therefore run dry first, and someone should read the flagged list before anything changes. In the Python SDK (`anthropic>=1.1.0`, admin credential required), a switch controls it:

```python
flagged = [
    k for k in client.beta.organization.api_keys.list(status="active", limit=1000)
    if k.expires_at is None
]
APPLY = False
for key in flagged:
    if APPLY:
        key = client.beta.organization.api_keys.update(key.id, status="inactive")
    print(key.name, key.status)
```

With `APPLY = False` the keys stay unchanged. Raj sets it to `True` only after the review, and `status="active"` reverses a mistaken deactivation.